Rafael administers Microsoft 365 for a publishing house on a Claude Enterprise plan. Staff already tag some documents and messages with labels, and an editor asks him whether those tags change what Claude reads.

They can, through a public beta rolling out on Enterprise plans. The tags are Microsoft Purview sensitivity labels. An organization can now pick such labels, and Claude won't read the content of Microsoft 365 files and email that carry them. The organization makes the choice, so the publishing house decides which of its labels to pick. Rafael's reply to the editor includes two caveats. The behavior works on a best-effort basis, so he does not describe it as a guarantee. The feature is also a public beta that is still rolling out, which means it may not have reached their organization yet.